# Worked example: reading the Slack fields of a Claude Tag session

Suppose `GET /v1/compliance/apps/sessions/remote`, the Compliance API's remote session list, returns an entry that includes these fields:

```json
{
  "product_surface": "claude_tag",
  "slack": {
    "channel_id": "C0456EFGH",
    "thread_id": "1700000000.000100"
  }
}
```

`product_surface` names the Claude product where the session was created, and `claude_tag` means a Claude Tag session started in Slack. The other current values are `cowork_remote` (Cowork on claude.ai web or mobile), `claude_in_slack_legacy` (the earlier Claude in Slack app) and `claude_projects` (a project whose `is_coordinated` is true). The field can be null for sessions that predate it, surfaces that do not stamp it and unrecognized tag values, and an unfamiliar value counts as unclassified, not as an error. Only `claude_tag` sessions can have a `slack` object.

Here the conversation is a thread in channel `C0456EFGH`. A direct message would have an ID like `D0789JKLM`. The `thread_id` is the `ts` of the thread's first message, known as `thread_ts` in Slack and the Activity Feed, and it is unique only inside its channel. For a whole channel or direct message it would be null.

The entry may describe the present or the past. `slack` shows the thread, channel or direct message being served now; failing that, the latest thread served; failing that, the whole channel the session was created for. It is null while the current thread has no first message, and a whole direct message is no longer named after the session stops serving it.

A null would not prove that the session never served Slack. Null also appears where no conversation is recorded, for all sessions while the list is not narrowed to the products it serves, and always on the messages endpoint.